When a dog-grooming booking app was only a side project, its developer paid for the Claude API with a personal credit card. The app is now a registered business with its own card, and the bookkeeper wants future charges to land there.

Payment methods for a Claude API account are managed on the Billing page in the Claude Console, the address being `platform.claude.com/spending/billing`. The developer opens that page to make the change. It is the same page on which credits are bought, with a $5 USD minimum purchase. Because the app runs on a standard account, major credit cards are accepted. Invoicing and other payment methods are something that enterprise customers can arrange. Further pricing questions can go to support@anthropic.com.